**Halting new `@Claude` conversations across Grid workspaces**

An admin may need new mentions to go unanswered in channels that several Slack Enterprise Grid workspaces share, whichever workspace they come from and despite any workspace or channel switch being on. One Claude Tag control does this, with two caveats. Existing threads Claude has joined, along with routines, may continue. The effect also extends to your other channels unless their workspace or channel switch is on. To apply it, open **Claude's access > Channels > Slack** (claude.ai/admin-settings/claude-tag/channels/slack) and turn off the enable switch heading the **General** tab.